**`text_editor_code_execution_tool_result` content block**

`text_editor_code_execution_tool_result` is the content block for text editor code execution outcomes in a beta Claude Messages API response (`POST /v1/messages`). Its `content` has four possible shapes: a view result, a create result, a str_replace result, or a `text_editor_code_execution_tool_result_error`. The `error_code` on the error object is `invalid_tool_input`, `unavailable`, `too_many_requests`, `execution_time_exceeded` or `file_not_found`.